**Q: Do I have to type the prompts for "Ship Your First Managed Agent" word for word? I assume Claude Code is looking for exact trigger phrases.**

No. The CLAUDE.md for this Claude Managed Agents workshop, in anthropics/cwc-workshops, expects people to use their own words and tells Claude Code: "Match the intent, not the wording." Its examples map like this:

| You say something like | Claude Code does |
|---|---|
| "get the agent online", "start" | Part 1 |
| "give it a team of investigators", "add multiagent" | Part 2 |
| "give it memory", "make it remember" | Part 3 |
| "let it write a postmortem PDF", "add the report" | Part 4 |
| "next" | The lowest-numbered part that is still a stub |

A stub is a placeholder function in `agent.py` that has not been implemented yet. Saying "part 1" through "part 4" also works.